**Q: My notes say the SSH and artifact settings for Claude Desktop are beta, so we've held off on them. Has that changed?**

Your notes predate Claude Desktop v19.28495.1 (2026-12-15), which took twelve managed settings out of beta.

The first group was `sshHostAllowlist`, `sshConfigs`, `sshClientPath`, `sshTransport`, `sshHostSandboxUnavailable`, `remoteFileDownloads`, and `sshHostProgramsPreinstalled`.

The artifact group was `artifactsEnabled`, `artifactsDesignEnabled`, `artifactsSlidesEnabled`, `artifactsDesignSystemsEnabled`, and `artifactsDesignSystemPlugins`.

Defaults stayed unchanged for all twelve. Two of them did change behavior in that release: removing a host from `sshHostAllowlist` began closing open connections and ending work there, and the `all` value of `remoteFileDownloads` began covering script files.